# Where compaction with preserved thinking runs

Claude models with preserved thinking check the thinking blocks you send back against the conversation that produced them. Compaction replaces older messages with a summary. When the API writes that summary, the thinking in turns you keep after the compaction block can stay valid, subject to conditions such as an unchanged `system` and `tools`. This combination, compaction with preserved thinking, is in beta on select Claude models, and every supported platform offers it through the Messages API.

The platforms are the Claude API, Amazon Bedrock, Claude Platform on AWS, Claude Models on Google Cloud (Google managed), and Microsoft Foundry in both of its forms, hosted on Anthropic and hosted on Azure. All of them have the feature in beta, but their model lists differ.

The Claude API has the full list of nine models:

- Claude Fable 5.2 and Claude Fable 5.1
- Claude Mythos 5.2 and Claude Mythos 5.1
- Claude Opus 5.6 and Claude Opus 5.5
- Claude Sonnet 5.6 and Claude Sonnet 5.5
- Claude Haiku 5.5

Two other platforms match that list exactly: Claude Models on Google Cloud (Google managed) and Microsoft Foundry (hosted on Anthropic). Amazon Bedrock, Claude Platform on AWS and Microsoft Foundry (hosted on Azure) each support a subset.

Requests turn the feature on with the beta header `compact-2026-09-04`. A beta header gives a developer access to experimental features and new model capabilities before they become part of the standard API.